**Who actually runs an MCP spec release? One person?**

Two people. SEP-3398, the Model Context Protocol process proposal accepted on 2026-10-14, assigns a primary and a secondary release manager to coordinate each release cycle. The roles rotate: the secondary for one release becomes the primary for the following release, so a manager serves two cycles in a row. The primary is accountable for the release calendar, review scheduling, freeze coordination and publication, among other duties, while the secondary takes part in that work and learns the release procedures. Release managers coordinate and escalate decisions; the role doesn't carry the authority to accept proposals.